Marcus sells roof replacements. He sent out a stack of prices last month, and many homeowners never said yes or no. He knows a nudge would help, but writing each message keeps sliding to next week.

Zapier for Home Services, a plugin in the Claude marketplace, includes a component for this called `estimate-follow-up`. It chases quotes and estimates that customers haven't approved, working through Zapier with six systems: Jobber, Housecall Pro, ServiceTitan, JobNimbus, DripJobs or Roofr. Marcus builds his estimates in Roofr, which is on that list.

The component's output is a draft: it writes follow-up texts or emails for the unapproved quotes and estimates. That takes care of the writing Marcus has been putting off, and it covers both channels, so a customer he usually texts and one he usually emails can each get a suitable message.